No particular plan is needed to use Claude with the Supersei sales CRM: every Supersei plan is supported, and so are trials. Ending the link is possible whenever the user chooses, either through Settings > API keys or from Claude itself. These terms apply to Supersei CRM, the connector listed in the Claude marketplace on claude.com.